**Q: I asked about a company my team has never tracked in Common Room. How does the account-research skill find it, and why does it want the domain?**

The account-research skill of the Common Room plugin, in Anthropic's knowledge-work-plugins repository, tells Claude to look the company up in Common Room's Prospector instead of stopping. Claude queries `ProspectorCompany` with `groupWebsite` `eq` the domain and requests six properties: `description`, `employees`, `revenueRange`, `subIndustry`, `technologies` and `location`.

That filter is built on the domain, so if you gave only a company name, Claude is told to ask you for the domain. The match has to be exact. The skill specifies `eq` because the `like` operator returns unrelated companies.